**From 1075×1520 to 924×1307**

A 1075×1520 image sent to a standard-tier Claude model becomes 924×1307 before padding. That result is the largest aspect-preserving size meeting three conditions: `ceil(w/28)*28 <= max_edge`, `ceil(h/28)*28 <= max_edge` and `ceil(w/28)*ceil(h/28) <= max_tokens`, where each 28x28 pixel patch costs one visual token and both limits are 1568 on that tier. Anthropic's Python reference function `resized_size` finds the size by binary searching the long edge, and it leaves dimensions alone when they already qualify. Pillow can apply its output:

```python
# image is a Pillow image; resized_size(width, height) returns (width, height)
image.resize(resized_size(*image.size))
```